# Lab Exercise: Patterns and Guards in a Managed Agents `match`

This exercise practices three Rust pattern techniques on the beta event stream of a Claude Managed Agents session. Start from a loop of the form `while let Some(event) = stream.try_next().await?` with a `match event` inside and `_ => {}` as the last arm. The aliases below stand for types in `anthropic::types::beta::sessions::events`: `Event` for `BetaManagedAgentsStreamSessionEvents`, `Block` for `BetaManagedAgentsAgentMessageContentBlock` and `Permission` for `BetaManagedAgentsAgentEvaluatedPermission`.

**Step 1: print only text.** An `AgentMessage` holds a list of blocks in `content`. Use `if let` so that blocks of other types are skipped.

```rust
Event::AgentMessage(message) => {
    for block in message.content {
        if let Block::Text(block) = block {
            println!("{}", block.text);
        }
    }
}
```

**Step 2: react only to paused calls.** `AgentToolUse` and `AgentMcpToolUse` need a response only when the permission is `Ask`, so a guard sends all other cases to the fallback arm. You write `approve`, which asks a person or applies your rule and denies in unattended runs. You also write `confirm`, which sends `user_tool_confirmation` with `BetaManagedAgentsUserToolConfirmationResult::Allow` or `::Deny`.

```rust
Event::AgentToolUse(call) if call.evaluated_permission == Some(Permission::Ask) => {
    confirm(&call.id, approve(&call.name, &call.input)).await?;
}
```

Write the MCP arm yourself, passing `format!("{}/{}", call.mcp_server_name, call.name)` as the name.

**Step 3: skip finished custom calls.** A result event can outrun its call. Handle `UserCustomToolResult` by inserting `result.custom_tool_use_id` into a `HashSet` named `closed` and dropping that ID from your approved calls. Then add this arm above your other `AgentCustomToolUse` arm:

```rust
Event::AgentCustomToolUse(call) if closed.contains(&call.id) => {}
```

**Check.** A finished loop also has arms for `UserToolConfirmation`, `SessionError`, `SessionStatusIdle` and `SessionStatusTerminated`.